Fetching the second batch of groups or custom roles from the Admin API requires a value that the first response handed back. It is opaque, so a Claude Enterprise client copies it exactly into `page` on the following request and does not alter it. A `null` in its place means the list is finished. Member and invite lists page by ID instead. The response field that carries this cursor is `next_page`.